At a university press, Ingrid works in both editorial and marketing. The administrator blocked Google Drive for marketing staff in Claude and is puzzled that Ingrid still uses it.

On the Claude Enterprise plan, custom roles are assigned to groups, and a member whose role is set to "Custom" can receive several roles through several groups. Connector permissions, which control access to connected apps and their tools, are additive across roles, the same as capabilities. The most permissive grant for each tool applies. Ingrid's editorial role sets Google Drive to "Always allow," and that outranks the marketing role's "Blocked."

To remove her access, the administrator can take her out of the editorial group or block Google Drive on that role's Connectors tab as well. The organization-wide tool policy under Organization settings > Connectors still caps the result, because Claude applies the stricter of policy and grant.